# Decision guide: choosing authentication for a Claude connector

A remote MCP (Model Context Protocol) server can admit Claude through OAuth 2.0, through a static credential, or with no authentication at all. Work through these questions to choose.

**Do your tools act as the individual user?** Choose OAuth 2.0, where each person signs in to your service with their own account when connecting. A static credential can't identify the user, since every member of a Team or Enterprise organization sends the same key.

**Is one fixed key enough?** The `static_headers` type has Claude send an API key or bearer token as a request header on every call. It is available to custom connectors on Free, Pro, Max, Ultra, Team, and Enterprise plans. Whoever adds the connector enters the credential once; on Team and Enterprise, that is an Owner, who enters it for everyone in the organization.

**Can anyone holding the URL use the server?** Then it can run with no authentication.

**Are only some tools tied to an account?** Lazy authentication leaves the other tools usable right away and asks for sign-in only when Claude reaches one that needs the user's account.

**Should an organization's users connect without a consent screen?** That is auto-connect, and the feature for it is Enterprise Managed Auth.

**Should people be able to sign up while connecting?** Add Claude as a sign-in option, so they can sign up with their Claude account.

**Were you planning a machine-to-machine grant?** Claude's OAuth client doesn't support `client_credentials`. The consent-gated alternative is Anthropic-held client credentials.